A size check that runs before pictures are sent to Claude on either Bedrock platform should look at the encoded string, because that is the form the limit counts. Passing the check image by image is not the whole story: the request as a whole faces a lower total size, and base64 is the only permitted source type. The figure to compare against is 5 MB (base64-encoded), the per-image limit for Claude vision on Amazon Bedrock and Amazon Bedrock (bedrock-runtime).